Omar, a freelance web developer, keeps several Claude Code sessions going for different clients. When he wants to get back into one or check its output, he remembers roughly what he called it but never its id.

Since Claude Code 2.1.290 he can use the name. That release added `claude attach <name>` and `claude logs <name>`, and in both commands part of a session name works in place of the session id. If one of his sessions is called bakery-storefront, he can type:

```bash
claude attach bakery
claude logs bakery
```

The first command attaches to that session and the second brings up its logs. In neither case does Omar have to look up the id or type the whole name.